Putting an image in a Zoom Team Chat chatbot message starts with its address in `img_url`. A link is optional, and its target goes in `resource_url`. The title and description sit together in an `information` object, where each one wraps its words in a `text` field, as shown below. These properties belong to the component of type `attachments`, which the Message Card Components Reference of the partner-built Zoom plugin, in Anthropic's knowledge-work-plugins repository, files under media components.

```javascript
"information": {
  "title": { "text": "Image Title" },
  "description": { "text": "Click to view" }
}
```